**Opting in to advisor consultations**

A developer who wants one Claude model to get advice from a second model during a request uses a server-side Claude API tool that is still in beta, so the request has to opt in. There are two ways to do it. One is to send the header `anthropic-beta: advisor-tool-2026-03-01`. The other, in Python SDK code, is to call `client.beta.messages.create(...)` and pass `betas=["advisor-tool-2026-03-01"]`. The feature that either form unlocks is the advisor tool.